A tester on a meeting-notes product filed a bug: the billing settings showed "Link your Claude account", while the login page showed "Link your Claude organization". The labels had been swapped. In Claude Platform OAuth the three "Link your Claude" phrases belong to two different buttons:

- The sign-in button may say "Link your Claude account" or "Link your Claude identity". Its sample `href` is `/auth/claude`, the back-end route that starts the sign-in.
- The Linked billing button says "Link your Claude organization". Its sample `href` is `/claude/billing/link`, the back-end route that starts the approval.

The two buttons have the same design, so the last word of the label is what shows users the difference. Claude Platform OAuth is a Beta Service, subject to change during the beta and possibly unsuitable for production use.